Lena trains new analysts at a private equity firm. One of them asks what happens if he starts a meeting-preparation request in Claude without saying which company or which kind of meeting he means.

For `/dd-prep`, the diligence-meeting preparation command in the private-equity plugin of Anthropic's GitHub repository anthropics/financial-services, the instructions cover both cases. When the user supplies details, Claude is told to use them. When the user supplies none, Claude is told to ask for three things: the company, the meeting type, and the topic focus. The meeting types named are management presentation, expert call, and customer reference.

Lena explains that he can type `/dd-prep` alone and expect the command to have Claude ask him for those items. An analyst who already knows she has a customer reference scheduled can include the company and meeting type up front, following the hint `[company name] [meeting type]`.